Leila Kurt, a protein designer, wants to hunt for remote relatives of a fold she is working on, and she is curious which tools Claude would have for that kind of structural search.

mgdb, the metagenomic database plugin in the Claude marketplace, can search for distant relatives by structure as well as by sequence. Seven of the tools on its listing carry Foldseek or AFDB in their names:

```
foldseek_search
foldseek_search_afdb
foldseek_search_esmatlas
foldseek_search_all
foldseek_to_3di
foldseek_afdb_status
afdb_structure
```

Six begin with `foldseek_`, and one, `afdb_structure`, begins with `afdb_`. Leila notes that data from Biohub's ESM Atlas in mgdb is under CC BY-SA 4.0, which matters if she reuses results from it. She adds mgdb and asks Claude for a structural search.